A hotel group's booking assistant uses a Claude Enterprise MCP tunnel, and its developer mistyped one letter of the tunnel domain. With the typo fixed, he is about to ask every other team for certificate details before cleaning up, and he wants to know if that audit is needed.

Two cleanup steps are conditional: comparing certificate authority (CA) fingerprints, and revoking credentials on the wrong tunnel. They apply only if another tunnel, called the wrong tunnel, is involved in at least one of these ways:

- This install or an added host used that tunnel's ID or tokens.
- Setup ran for that tunnel.
- That tunnel lists the install's CA.

If none of these holds for the hotel install, he skips both steps. He still has an Owner revoke any setup tokens he got for the correct tunnel, since that step is always done.